A computer science student named Farid needs only a script that fetches Zoom reports for a class project. Seeing how many skills the Zoom plugin for Claude offers, he wonders whether all of them should be pulled in just in case.

The plugin, which is partner-built and kept in Anthropic's knowledge-work-plugins repository, says otherwise. Its Query Routing Playbook, a reference file of the `zoom-general` skill, ends its sequencing steps with this instruction to Claude: "Keep the chain minimal; do not add extra skills without explicit need." The chain is the ordered list of skills chosen for a query.

For Farid, that means `zoom-general` for triage, `zoom-oauth` if protected resource access is required, and `zoom-rest-api` for report operations. Skills such as `zoom-rtms` or `zoom-websockets` stay out, since nothing in his request involves live media or low-latency events.